**Does the batch discount only cover the prompt side? Asking for Claude Fable 5.1.**

It covers both sides. Batch API requests to Claude Fable 5.1 get 50% off input tokens and 50% off output tokens. The base rates are $10 per million input tokens and $50 per million output tokens, so batched work comes to $5 and $25 per million.

Take a job with 4 million input tokens and 1 million output tokens. At base rates, input costs $40 and output costs $50, for a total of $90. Sent through the Batch API, the same job costs $20 plus $25, or $45. An output token on Claude Fable 5.1 costs five times as much as an input token in either mode.